The Claude Code wrap-up allowance lets Claude Code keep working briefly when a subscriber's five-hour session limit is reached partway through a response, so that it can finish the current step instead of stopping mid-step. During that time Claude Code displays "Usage limit reached · wrapping up". The allowance is small and capped, and what it uses counts toward the weekly limit. It covers only a response already in progress, never a new message sent after the limit. Because the rollout is gradual, some accounts may not have it yet.